**Q: My Zoom RTMS backend is misbehaving and I'd love more detail in the logs, ideally as JSON. What can I tweak?**

The SDK for Zoom Realtime Media Streams (RTMS) reads three optional logging variables, which the Zoom plugin's `zoom-rtms` skill lists. `ZM_RTMS_LOG_LEVEL` accepts error, warn, info, debug or trace. `ZM_RTMS_LOG_FORMAT` accepts progressive or json. `ZM_RTMS_LOG_ENABLED` is the switch for logging, and the skill's example sets it to `true`. For your case, pick debug or trace and the json format:

```bash
ZM_RTMS_LOG_LEVEL=debug
ZM_RTMS_LOG_FORMAT=json
ZM_RTMS_LOG_ENABLED=true
```

The skill's own sample uses `info` for the level and `progressive` for the format.